Fatima is modeling job records for a Model Context Protocol (MCP) client and wants to leave room for jobs that depend on smaller jobs. SEP-1686, the MCP tasks proposal created 2025-10-20, sketched how the task status response could grow to support possible future nested tasks, shown here as a TypeScript shape:

```typescript
{
  taskId: string;
  status: TaskStatus;
  keepAlive: number | null;
  pollFrequency?: number;
  error?: string;

  // Extensions for nested tasks
  parentTaskId?: string;
  childTasks?: Array<{
    taskId: string;
    toolName: string;
    arguments?: object;
  }>;
}
```

The optional `parentTaskId` identifies a subtask's parent. Each `childTasks` entry holds a pre-generated `taskId`, the `toolName` to call and optional `arguments`. The proposal said that the existing task metadata and status lifecycle were designed to be forward-compatible with these extensions. Both fields were future work, so Fatima shouldn't expect servers to send them on the basis of SEP-1686. The current MCP specification is authoritative.